**Passing safeguards on, and responding to cases**

A company can extend Enterprise Frontier Safeguards (Zero Data Retention for eligible organizations on Claude's most capable models, in the Messages API) to its customers, provided the company is approved and those customers are eligible. This option is Enterprise Frontier Safeguards for customer traffic. When a review team wants its in-house tooling to list Safety Cases, read the flagged messages in them and submit the team's response, it uses the Safety Cases API.